**Q: When the Etsy SEO plugin for Claude suggests tags, where do the keywords come from? I'd like to know they aren't a mystery.**

In the SEO Optimize Listing for Etsy plugin from the Claude marketplace, titles and tags are handled by the `write-title-and-tags` skill. It writes or improves an Etsy listing's title along with its 13 tags. For keywords, it uses MakeBox keyword data, on the condition that the seller is signed in. It also shows the source of each keyword, so you can see where a suggestion came from. The skill is meant for when a seller asks for a better title, new tags or keywords.